A spreadsheet add-in turns plain-English requests into formulas through the Claude API. Its developer must pick one of two Claude models by Monday, and her scoring script shows one of them eleven points ahead. She is ready to switch.

That script is an eval: a set of test cases, a harness that runs them, and a grader that scores the output. Guidance for building evals on Claude Platform puts one step ahead of the decision, which is to check that the eval itself is sound before trusting it to say which model, prompt or configuration is better. A broken eval produces confident-looking numbers that point in the wrong direction, so the size of the gap does not settle anything yet.

She holds the switch and audits the cases, the harness, the cost and latency measurements, the grader, and whether the eval carries enough signal for this choice.